**Decision guide: which late-cycle MCP milestone applies to your work?**

SEP-3398 (accepted 2026-10-14) sets several milestones in the last months before a Model Context Protocol (MCP) specification release. A SEP is an MCP proposal. Pick the row that matches what you need.

| You need to know | Milestone | Timing before release |
| - | - | - |
| Which proposals are in scope | Soft freeze | 2.5 months |
| When SDK betas are available to test | SDK beta | 1.5 months |
| When only emergency changes remain possible | Hard freeze | 1 month |
| When final materials appear | Release | 0 months |

**If you are getting a proposal into the release,** soft freeze is your deadline. Review closes, and scope is limited to SEPs that are Final and merged by then.

**If you maintain an SDK,** implementation of a proposal begins after that proposal is accepted. Betas of Tier 1 SDKs, a level in MCP's SDK tiering policy, are published for ecosystem testing at the SDK beta milestone.

**If you want a specification change in the final month,** hard freeze restricts changes to emergencies.

**If you are waiting for published output,** release day brings the specification together with release notes and readiness guidance.

In every case, treat the timing column as a planning target. The offsets are calendar months, which is why half-month values such as 2.5 and 1.5 appear. For an exact date or deadline, the published release calendar is the authority.